When scheduled sessions stop appearing on a self-hosted Claude Managed Agents server, the run records of the scheduled deployment are the first place to look for an error. If runs keep firing and each one fails, repair what they report; failures continue until then, and the scheduled deployment is in the active state. If the agent behind it was archived, you need another scheduled deployment built on an active agent, because the server has put the old one in the archived state.